**Q: I manage our backlog, and copying audit findings into tickets by hand gets old fast. Can Anthropic's accessibility-review skill file them for me?**

It is written to do so, provided a project tracker connector is connected. The accessibility-review skill in Anthropic's Design plugin refers to that connector with the placeholder `~~project tracker`. When one is available, the skill tells Claude to create a ticket for each accessibility finding and to include the finding's severity and the WCAG criterion it relates to. It also tells Claude to link findings to existing accessibility remediation epics. These two instructions apply only when the project tracker is connected.